# How verification differs for Cargo, OCI and MCPB packages

The MCP Registry, currently in preview, lists servers for the Model Context Protocol (MCP). Each server is described by a `server.json` file, and each package type has its own verification method.

**Cargo crates** are verified through text. The registry searches the package README for `mcp-name: $SERVER_NAME`, where `$SERVER_NAME` must equal the server name in `server.json`. The version it reads is the HTML rendering that crates.io serves from its static CDN. Because crates.io drops HTML comments while converting markdown, a token hidden as `<!-- mcp-name: ... -->` vanishes. That trick is valid for PyPI and NuGet packages only among these three README-based types, and Cargo authors have to leave the token visible.

**Docker/OCI images** are verified through metadata on the image. The registry checks for the `io.modelcontextprotocol.server.name` annotation, and its value must match the server name as well:

```dockerfile
LABEL io.modelcontextprotocol.server.name="io.github.username/kubernetes-manager-mcp"
```

**MCPB packages**, which are artifacts hosted on GitHub or GitLab releases, follow a rule about the URL. The `identifier` must include the string "mcp". A `.mcpb` extension supplies it, and so does a repository name that contains those letters.

MCPB entries also carry a required SHA-256 hash in `fileSha256`, and here the checking is done elsewhere. The MCP Registry leaves the hash unvalidated. MCP clients validate it before they install the file, to ensure its integrity, and a downstream registry may add validation of its own.